The Flourish Connector is a plugin for Claude that appears in the Claude marketplace under the name "Flourish", at claude.com/marketplace/plugins/flourish-studio. Its tagline reads "Turn data into interactive charts you can edit". According to its listing, the connector turns Claude into a chart-making assistant for real Flourish projects, meaning that the charts Claude builds are created in the user's own Flourish account.